A data analyst named Devon uses Claude on his laptop all day. His analytics service keeps placing its own filterable dashboard in the chat, and he wants to switch that off for his account.

The dashboard is the app of an interactive connector, a connector that shows a service's interface inside a Claude conversation. In claude.ai on the web and in the Claude desktop app, Devon blocks the tools behind it like this:

1. Go to your connectors at https://claude.ai/customize/connectors/yours and select the connector.
2. Under **Tool permissions**, find **Interactive tools**.
3. Select **Blocked** for the whole group or for a single tool.

Claude can't use a blocked tool at all afterward, so a request that used to open the dashboard may go unanswered. The analytics connector's remaining tools continue to work.